If a valid image from a Model Context Protocol (MCP) tool arrives as a `text` placeholder despite `mcp-client-2026-11-21`, the cause may lie outside the image. The organization or workspace might use zero data retention, Access Transparency, or customer-managed encryption keys. The Messages API request might enable tool result clearing, or contain a tool or server recognized by the API as a finance or health service. A fallback model might have taken over before the tool returned the image. Each is a case where the beta MCP connector can leave images out.